Bedtime stories from a children's reading app came out nicely varied, and the developer credits the randomness values set on each Claude request. He wants to carry them through the upgrade to the `anthropic` Python SDK 1.x, where `temperature`, `top_p` and `top_k` break as arguments to SDK calls.

The default fix is to delete them. Moving them into `extra_body` is a narrow exception that needs three conditions to hold together:

1. The code still sends API version `2023-06-01` after the upgrade. SDK 1.x sends that version, while 2.x sends `2026-10-21`.
2. That particular call pins an older model.
3. The call visibly depends on the setting.

If the story call meets all three, the project owner can choose `extra_body` for it. A summary call in the same app that merely inherited the values fails the third condition, so its sampling parameters are removed.